Tomás co-owns a catering business and needs something he can open with his partner on Monday, since a chat message is awkward to go through together. In the worked example of the cash-flow-snapshot skill, part of Anthropic's Small Business plugin, the output includes an XLSX spreadsheet workbook alongside the chat summary.

The file name carries a date. For the sample forecast, which starts on April 23, 2026, it is:

```
cash-flow-snapshot-2026-04-23.xlsx
```

The workbook contains three sheets, named Summary, Detail and Risks. The plugin's README says that it does not provide financial, tax, legal or HR advice and that all outputs should be reviewed before use, by a qualified professional where appropriate, which applies to the workbook that Tomás and his partner go through.